**Turns 1 to 9 have thinking from my original model. Turn 10 fell back. What gets sent now?**

*Beginner question: does the Claude SDK's fallback middleware wipe all the old reasoning, or does the new model receive it?*

The client-side fallback middleware (beta) leaves those nine turns alone. Thinking blocks in turns that have no `fallback` block pass through unchanged. The filtering happens at the API, which drops the thinking blocks that the fallback model can't read. How much reasoning survives depends on which model switch took place.

Turn 10 follows separate rules because it contains a `fallback` block, the marker for the handover after a refusal. C#, Go, and Java remove thinking blocks that precede the last `fallback` block in that turn. In Python, TypeScript, Ruby, and PHP, you leave them out yourself after a fallback partway through a stream.